Three teams sharing one Claude Platform organization can each run their Claude API work separately and still leave billing and administration in one central place. The feature for this is the workspace, and it separates projects or environments as well as it separates teams. Each new one uses a slot from a default allowance of 1,000 per organization. The organization's default workspace takes no slot, and an archived workspace doesn't take one either.